**`mcp_servers`, `mcp_server_name` and `url` across SDKs**

`mcp_servers` declares Model Context Protocol (MCP) servers on a Claude Managed Agents (beta) agent, `mcp_server_name` ties a toolset to one of them, and `url` gives a server's endpoint. Four SDK languages spell these fields in their own way:

| Field | Java, PHP | C# | Go |
| --- | --- | --- | --- |
| `mcp_servers` | `mcpServers` | `McpServers` | `MCPServers` |
| `mcp_server_name` | `mcpServerName` | `McpServerName` | `MCPServerName` |
| `url` | `url` | `Url` | `URL` |